**Fixing a clumsy sentence in Claude's summary**

*Ha, the compaction summary called my project a "tool" when it's really a game. It's readable text, so can I just tweak the wording before I send it back?*

Leave it alone. The `compaction` block produced by on-demand compaction, a beta Claude API feature using the `compact-2026-09-04` header, carries two parts besides its `type`. The `content` field is the summary as text you can read, and the `signature` field comes with it:

```json
{
  "type": "compaction",
  "content": "Summary of the conversation: ...",
  "signature": "EuYBCkQY..."
}
```

Both strings are shortened above. Reading, logging or displaying `content` is fine, but later requests must include the block exactly as the API returned it, signature included. Your next turn follows the block in `messages`, so that is where you can tell Claude the project is a game.